**OpenAI Ads Optimizer by Automations.app: an overview**

OpenAI Ads Optimizer is a plugin in the Claude marketplace on claude.com. Its name contains the word OpenAI, but the plugin comes from Automations.app, which describes it as a set of independent educational skills for OpenAI ChatGPT Ads. The marketplace listing states the relationship directly: "Not affiliated with or endorsed by OpenAI."

The plugin is organized into skills, each a named unit devoted to one advertising task. There are 19 of them, and together they span eight areas: campaign planning, context hints, creative, budgets, conversion measurement, reporting, feeds and policy review.

Two skills show how narrowly each one is scoped. The first, `ad-copy-variant-studio`, handles wording. It drafts clear headline and description variants for ChatGPT Ads, and it works from the product claims and landing page claims that the user provides. The substance of the copy therefore starts with the advertiser, and the skill supplies alternative phrasings.

The second, `ad-group-architecture`, handles structure. According to Automations.app, it creates a clean hierarchy with three properties: themes that are meaningful, destinations that are distinct from one another, and names that are friendly to analysis. One skill concerns what an ad says, while the other concerns how ads are grouped and labeled.